**How to turn Claude's click positions into screen positions for computer use and browser use**

With the computer use and browser use toolsets on Claude Platform, your application captures screenshots and zoom images and returns them to Claude in a `tool_result`. These images skip the automatic downscaling that ordinary image inputs get. One that is over the model's limits causes a validation error, so sizing is handled on your side in both directions.

1. Record the pixel dimensions of the capture.
2. Shrink the capture until it fits the model's limits, and record the size you send.
3. Clamp the point Claude returns to the sent size. A coordinate a few pixels past the edge would otherwise scale to a position outside the capture.
4. Divide by the sent size to get relative coordinates, then multiply by the capture size.
5. If the display is HiDPI, meaning screenshot pixels and logical coordinates differ, divide by the display scale factor.

This Python function covers steps 3 to 5 for a full-screen capture:

```python
def to_screen_point(x, y, sent_w, sent_h, capture_w, capture_h, scale_factor=1):
    x = min(max(x, 0), sent_w)
    y = min(max(y, 0), sent_h)
    rel_x, rel_y = x / sent_w, y / sent_h
    return (rel_x * capture_w / scale_factor, rel_y * capture_h / scale_factor)


print(to_screen_point(320, 200, 1280, 800, 2880, 1800, 2))  # (360.0, 225.0)
```

In the call shown, a 2880x1800 capture went out at 1280x800. The point (320, 200) lies a quarter of the way along each axis, which is (720, 450) in screenshot pixels and (360, 225) in logical coordinates at a scale factor of 2. Relative coordinates work against other surfaces too: multiply them by the dimensions of an original image or a full-resolution scan.